**When a Zoom Video SDK app needs a key from marketplace.zoomgov.com**

A separate SDK key, obtained at https://marketplace.zoomgov.com/, is needed in one case that the Zoom plugin's framework-integrations guide calls out for Video SDK web developers. The Zoom plugin is a Claude plugin for planning, building and debugging Zoom integrations. The case in question is any use of the Zoom Video SDK with Zoom For Government, which the guide shortens to ZFG.